A researcher who wants Claude to run quality control on a single-cell RNA-seq dataset can add a skill built for that job. With it, Claude works according to scverse best practices, filters with a MAD-based method, and generates a comprehensive set of visualizations. The name of this skill, which is available for both Claude.ai and Claude Code, is single-cell-rna-qc.